**Telling a Node.js project from a Rust project in a Claude Code hook**

Recording whether a project is Node.js or Rust takes two file checks in a hook script. After `cd "$CLAUDE_PROJECT_DIR" || exit 1`, the presence of package.json marks Node.js. Cargo.toml is tested only when package.json is absent, and it marks Rust. The result is appended to the file named by `$CLAUDE_ENV_FILE` as one of these lines:

```bash
echo "export PROJECT_TYPE=nodejs" >> "$CLAUDE_ENV_FILE"
echo "export PROJECT_TYPE=rust" >> "$CLAUDE_ENV_FILE"
```

These steps make up load-context.sh, the sample script for the Context Loading pattern in the "Common Hook Patterns" reference of Anthropic's plugin-dev plugin for Claude Code.